**Estimating input size for Claude requests that return sources**

Someone estimating token use for a document question-answering app on the Claude API should allow a little extra on the input side once answers need to carry sources. The same documents and the same question take slightly more input tokens, because content is added to the system prompt and the documents are chunked into citable pieces. That small overhead appears when the citations feature is enabled by setting `citations.enabled` to true on the request's documents.